Turning an estate brief's flagged problems into tracked work begins with drafts. Every flag gets a proposed CRM task stating what the follow-up is, how high its priority is, and who should own it: the advisor or the household's estate attorney. The advisor sees the complete list of drafts while nothing has yet been created in the CRM. This procedure is Step 8, "Write Follow-Ups Back to the CRM", of the estate-and-tax-brief skill that Anthropic ships in its Claude for Financial Advisors plugin.